`Anthropic.Bedrock` is the Anthropic C# SDK's NuGet package for Amazon Bedrock, and it has two clients, one for each endpoint. `AnthropicBedrockMantleClient` is for the `bedrock-mantle` endpoint and takes an optional `MantleAwsClientOptions` config object. `AnthropicBedrockClient` is for the `bedrock-runtime` endpoint and its `InvokeModel` API. That second client accepts `AnthropicBedrockCredentialsHelper.FromEnv()` or explicit credentials.

```bash
dotnet add package Anthropic.Bedrock
```